**Q: I corrected Claude in my Claude Tag DM about how we name our reports, so my teammates get the fix now too, correct?**

No, that correction stayed with you. In Claude Tag, a preference or correction saved in a direct message (DM) shapes only that DM, and what Claude learns there is never added to the notes it shares across the workspace. Said in a public channel, the same correction helps everyone in that channel. If the report naming matters to the team, tell Claude in the public channel where your teammates work with it. Personal preferences that only you need can stay in the DM.